**Q: What do reviewers of anthropic-sdk-ruby expect from a bug fix, as far as tests and duplicated code go?**

REVIEW.md, the code review instructions in anthropics/anthropic-sdk-ruby (the Anthropic SDK for Ruby), has one item for each.

On tests, a reviewer reports as Important a behavior change that has no test that fails before the change and passes after it. Both halves matter: a test that already passed before the change doesn't meet the description.

On duplication, a reviewer reports as Important a fix made to one copy of logic that exists more than once. If the same logic appears in several places and only one of them is corrected, the PR gets flagged.